**Q: I want to run a command against every Claude Managed Agents agent in my account. How do I get `ant` list output into something `xargs` can consume?**

Add `--transform id -r` to the list command. On a list endpoint, the Anthropic CLI (`ant`) then emits one bare ID per line, which is the form `xargs` works with. `--transform` extracts fields with a GJSON path, so no `jq` step is needed.

```sh
ant beta:agents list --transform id -r \
  | xargs -I{} ant beta:agents retrieve --agent-id {}
```

Agents are a beta resource, and the `beta:` prefix sets the right `anthropic-beta` header automatically. List endpoints auto-paginate, so the pipeline covers the whole result set. To cap the total, add `--max-items N`; `--limit` only sets the server page size.